**Doesn't Claude still have to read every expense record to write its answer?**

*I assumed the raw records get printed back in the end anyway, so I don't see what running code saves.*

They didn't get printed back in the Claude Cookbook's expense example for Programmatic Tool Calling (PTC), dated November 24, 2025. PTC has Claude write code that calls tools inside the code execution environment. In that run with `claude-sonnet-4-6`, the stdout in the final response was a compact report with no raw line items. Each over-budget employee got a name and ID, budget limit, travel spending and amount exceeded:

```
Alice Chen (ENG001)
  Budget Limit: $5,000.00 (Standard)
  Travel Spending: $9,177.88
  Exceeded By: $4,177.88
```

Carol White (ENG003) and Grace Taylor (ENG007) appeared in the same format. Claude then wrote its final text summary, repeating those figures.